`Esc` at an empty prompt, `Ctrl+C`, and the **Don't continue automatically** row in `/rate-limit-options` are the ways to cancel Claude Code's usage-limit wait. That wait is the state in which Claude Code (v2.1.234 or later, in an interactive session signed in with a claude.ai subscription) holds the session open after a claude.ai usage limit stops Claude mid-task, then continues the task once the limit resets. Any of the three calls off the pending continuation. Claude Code confirms with a line that starts `Automatic continue cancelled`.